The Organization settings page in the Claude Console, at `platform.claude.com/settings/organization`, is where an individual Console account sets up an organization. This step is a prerequisite for the Admin API, which manages members, workspaces, invites and API keys programmatically. Until the organization is set up, the account remains an individual one, and individual Claude Console accounts cannot create an Admin API key.